To see the day laid out, a user of the Unpaid Intern plugin from the Claude marketplace has a dedicated command. Its output includes the items that need the user, the calendar, the things the user is waiting on, and preparation for tomorrow. The plugin's listing gives the name of this command as `/briefing`.